Labels like `ticket_881` or `row-17` work for telling apart the requests in a Claude batch, while `ticket 881`, an empty string or a 65-character value do not. The rule is the regular expression `^[a-zA-Z0-9_-]{1,64}$`, and every label must be unique. On the Message Batches API this label is called `custom_id`. It sits beside a `params` object that holds what a normal Messages API call would contain (`model`, `max_tokens`, `messages` and so on), and the list of these pairs is passed as the `requests` parameter when the batch is created.